**Okay, this looks like a bug. I sent Claude a 200k-token document plus a short question and `input_tokens` says 50. Where did the rest go?**

The count is correct. With prompt caching on the Claude API, `input_tokens` does not represent all input. It counts only the uncached tokens after your last cache breakpoint, the final position marked by `cache_control`, so it is typically far smaller than the total when content is cached.

For an already cached 200k-token document and a 50-token question, usage reports `cache_read_input_tokens` of 200,000, `cache_creation_input_tokens` of 0, and `input_tokens` of 50. Summed, the request has 200,050 input tokens. Look at all three fields when you work out costs or rate limit usage, since `input_tokens` alone shows only a small portion.